A developer at a freight brokerage has an agent that reconciles carrier invoices using scripts on company machines. She wants those machines to pick up jobs on notification and needs the order of operations.

Claude Managed Agents supports this for self-hosted sandboxes, where tools execute on your infrastructure and a worker claims jobs from Anthropic's work queue. The pattern, called webhook-driven wake, has four steps, shown here with the Python SDK's beta methods:

1. Register a webhook for the `session.status_run_started` event.
2. Verify each delivery with `client.beta.webhooks.unwrap()`.
3. Drain the queue, meaning claim items until none remain, with `client.beta.environments.work.poller()` and `drain=True`.
4. Hand every claimed work item to `handle_item()`, which services one already-claimed item without polling.

Steps 3 and 4 belong in a background task, because a session run lasts longer than the webhook delivery timeout.